A consultant reviewing a competitor list wants a test for "complete". The asset-comps skill in Anthropic's anthropics/life-sciences repository calls that point saturation, and its enumeration phase sets three requirements.

First, multiple strategies have been tried: a trial registry search by indication, paged through all results; ChEMBL target and drug search on the subject drug's target and related pathway targets; web searches for competitive landscape overviews and treatment guidelines; and sponsor searches for known players.

Second, cross-validation searches such as "[indication] competitive landscape [current year]" and "[target] pipeline" return no new names.

Third, the full landscape is covered: same-target drugs, standard-of-care and adjacent-mechanism drugs, the Phase I/II/III pipeline, withdrawn, discontinued or failed programs, programs run or approved only outside the US, and programs from private companies and academic sponsors. The consultant can check the list against all three.